# Code review: the newsletter auto-archiver in the email-agent demo

Under review is `agent/custom_scripts/listeners/auto-archive-newsletters.ts`, a TypeScript example from the email-agent demo in Anthropic's claude-agent-sdk-demos repository. It is a listener, meaning a script whose handler runs on an event. Its id is `auto_archive_newsletters`, its event is `"email_received"`, and its job is to archive newsletters and promotional emails automatically.

```typescript
export async function handler(email: Email, context: ListenerContext): Promise<void> {
  const from = email.from.toLowerCase();
  const subject = email.subject.toLowerCase();

  const isNewsletter =
    from.includes("newsletter") ||
    from.includes("noreply") ||
    from.includes("no-reply") ||
    subject.includes("unsubscribe");

  if (!isNewsletter) return;

  try {
    await context.archiveEmail(email.messageId);
    await context.markAsRead(email.messageId);
    await context.notify(`📦 Auto-archived newsletter: "${email.subject}"`, {
      priority: "low"
    });
  } catch (error) {
    console.error("Failed to archive:", error);
  }
}
```

**Detection.** Lowercasing the sender and subject first makes the four checks ignore capitalization. Three of them look at the sender and one at the subject, and the body is never read. Any sender containing "noreply" or "no-reply" matches, whether or not the message is promotional.

**Early exit.** Mail that matches none of the checks leaves the handler before any mailbox action happens.

**Actions.** Both `archiveEmail` and `markAsRead` identify the message by `email.messageId`, and they run in that order.

**Notification.** The closing `notify` call uses `priority: "low"` and is optional. A user who wants newsletters to disappear silently can delete that call and keep the rest.

**Error handling.** All three context calls share one try/catch block, and a failure is written out with `console.error`. Because the block is shared, the text "Failed to archive:" is logged even when the failing call was `markAsRead` or `notify`, so the logged `error` value is what identifies the cause.